**Q: On our servers a symlink points at the users' home directories, and one person works through a link into a dot-folder in their home. What goes in Claude Desktop's `allowedWorkspaceFolders` for SSH sessions?**

Neither link belongs there, and neither target does. For the link that leads to an SSH user's home or a folder containing one, list the working folders inside the homes instead, such as `~/projects`, and write each path from `~` rather than from the link. For a link that leads to a hidden folder in a home, such as `~/.ssh`, or to a folder inside one, have the user move to a folder that isn't hidden and isn't their home, and list that folder.